An ID beginning with `tnl_` names a tunnel, and one beginning with `tcrt_` names a tunnel certificate. Archiving a certificate takes one of each, placed in the URL path: the `tnl_...` value goes in `tunnel_id` and the `tcrt_...` value goes in `certificate_id`. These are the two string path parameters of Archive Tunnel Certificate, `POST /v1/tunnels/{tunnel_id}/certificates/{certificate_id}/archive`, in the Claude API's research-preview Tunnels API, which needs the header `anthropic-beta: mcp-tunnels-2026-06-22`.